Requests from a music-licensing platform's admin scripts used to pass through a proxy. After the developer added `--profile` to select a named profile in the `ant` CLI, the Claude API calls stopped going there, although `ANTHROPIC_BASE_URL` still holds the proxy's address.

This is how profiles behave. With `--profile`, requests ignore `ANTHROPIC_BASE_URL`. They also ignore any `Authorization` or `X-Api-Key` line in `ANTHROPIC_CUSTOM_HEADERS`, the variable that adds custom HTTP headers. The exception is when a key or token is piped to the command.

The proxy or gateway should be named in one of two other places: the profile's `base_url`, or the `--base-url` flag, which overrides the API base URL for a command.

```bash
ant --profile licensing --base-url https://proxy.example.com models list
```

Adding `--debug` prints the HTTP request to stderr, including the host it targets.